The "newest first" toggle on a piano-lesson app's teacher screen stopped having any effect, and its saved "load more" position no longer worked. The screen lists an agent's notes about students from a Claude Managed Agents memory store, and the developer had just adopted the `agent-memory-2026-07-22` beta header.

Both symptoms matched that header, which was added on July 2, 2026. With it, `GET /v1/memory_stores/{memory_store_id}/memories` ignored the `order_by` and `order` parameters and returned memories in a stable, server-defined order. A screen that needs its own ordering therefore sorts the results in application code.

Page cursors, the markers that locate a page of results, also depend on the header: one issued without it is not valid with it. The developer discards stored cursors and starts again from the first page. The older `managed-agents-2026-04-01` header was set to adopt the same list behavior on July 22, 2026.